**Worked example: sending a deck from Claude to cloud storage**

Consider a user on the Max plan who has had Claude make a slide deck and wants it in cloud storage. Claude's connector file transfers cover this case. A connector links Claude to another app, and file transfers let the user ask Claude to move files to or from that connected app.

1. **The plan.** File transfers are on for Max, as they are for Pro and Ultra.
2. **The connector.** The feature works with directory connectors whose developers have added file support. The user's cloud storage app needs to be connected through a directory connector of that kind.
3. **The request.** The user asks Claude to put the deck into the cloud storage app.
4. **The check.** If this is the first file going to that app, Claude asks the user before sending it.

Suppose the same user later wants a file sent to a second connected app. Claude asks before it sends the first file to each app, so the question comes up again for the second one.

The reverse direction is also part of the feature. Besides sending a file out, the user can ask Claude to save a file that the connected app offers. That request also relies on a directory connector to which the developer has added file support.